Azure Cost Management is where spend on Claude in Microsoft Foundry is visible. It shows aggregated Claude Consumption Units (CCUs), the unit Anthropic reports hourly to the Azure Marketplace after rating token usage in USD and applying any negotiated discount. Since each CCU is fixed at $0.01 USD, an aggregate of 4,000 CCUs corresponds to $40.00 in pre-tax fees.